An aquarium's maintenance app uploads water-quality logs, attaches each one to a Claude Managed Agents session, and later tries to match sessions to logs by comparing file IDs. No match is ever found.

Mounting an uploaded file produces two IDs. Session creation makes a session-scoped copy of the file, and that copy gets its own `file_id`. In TypeScript:

```ts
const uploaded = await client.beta.files.upload({ file })
const session = await client.beta.sessions.create({
  /* ... */
  resources: [{ type: 'file', file_id: uploaded.id, mount_path: '/data.csv' }],
})
// session.resources[0].file_id !== uploaded.id
```

Here `uploaded.id` names the original file, while `session.resources[0].file_id` names the copy. Since the two values differ, the app cannot link them by comparison. It can store `uploaded.id` beside the session in its own records at creation time and look up logs from there.